The regulatory references category of Section 11 in Anthropic's clinical trial protocol skill (GitHub repository `anthropics/life-sciences`) names five items. First is 21 CFR Part 50, Protection of Human Subjects, followed by 21 CFR Part 56, Institutional Review Boards. The third entry is 21 CFR Part 312 for drugs or 21 CFR Part 812 for devices. ICH E6(R2), Guideline for Good Clinical Practice (November 2016), comes fourth, and the WMA Declaration of Helsinki (2013) fifth. Additional FDA or EMA guidance relevant to the intervention or indication is added after them.